**Claude's changes to a design system aren't in its folder**

Changes that Claude made to a design system after the user added it are not stored in that design system's folder. This matters when moving to a new device, because copying the folders and adding them again is how a user brings over design systems added on the computer. That manual step is needed since they are among the items left out of a Claude Desktop on third-party (3P) export.